With a Message Batch ID and an API key in shell variables, one curl command fetches a batch's `.jsonl` results from the Claude API:

```bash
curl https://api.anthropic.com/v1/messages/batches/$MESSAGE_BATCH_ID/results \
    -H 'anthropic-version: 2026-10-21' \
    -H "Authorization: Bearer $ANTHROPIC_API_KEY"
```

Only two headers are sent, one for the version `2026-10-21` and one for bearer authorization with the key. The command has no request body, and the batch is identified by the path alone. The GET endpoint that it calls is Retrieve Message Batch results.